Before a note is written to Greenhouse or a nudge message is sent, the recruiter sees a preview and has to say yes; this is how the Claude marketplace listing for the Greenhouse plugin describes the behavior of its skills. The only channel for a nudge is the chat or email tool that belongs to the user. On the reading side, the listing says that the plugin stays within the user's Greenhouse permissions.